**`upstream.allowed_ips`: location, default and override**

`upstream.allowed_ips` lists the address ranges that the proxy of a Claude Enterprise MCP tunnel allows for its routes. By default those are the RFC 1918 private ranges. When an OAuth authorization server's address lies outside them, add the narrowest range that covers it. The setting goes under `gateway.config` in chart values, or in `config/mcp-proxy.yaml` on Docker Compose. Your list replaces the default, so it must also name the ranges that your other servers use.